Each month Carla, a finance analyst, splits her company's Claude spending by product in a spreadsheet, and she asks a developer whether a C# job could pull narrower figures for her.

The usage and cost reports fit, since they have a product filter. In the Anthropic C# SDK, version 13.21.0 (2026-12-14) added Claude Meetings to that filter and added chat and session tags to the reports. Version 13.23.0 (2026-12-18) added Claude Science to the filter.

Her questions about activity belong to analytics. Version 13.22.0 (2026-12-16) added plugin IDs to organization plugin analytics. Version 13.23.0 added connector file upload and download counts to user analytics, and each user's tagged request count to the analytics users report. With 13.23.0 or later, the developer has all of these additions in one package version.